# Worked Example: Tracing One Compaction Event on the Claude API

Compaction swaps an agent's older conversation for a model-written summary when the context passes a token trigger, so the agent continues in a much smaller window. This example follows the research agent from the Claude Cookbook demo of March 20, 2026, which used these Python settings for the beta feature:

```python
betas = ["compact-2026-01-12"]
context_management = {
    "edits": [
        {
            "type": "compact_20260112",
            "trigger": {"type": "input_tokens", "value": 180_000},
        }
    ]
}
```

The task was a comparative review of model organisms, read in two batches of four files of about 27,000 tokens each.

| Turn | Context (tokens) | What happened |
|---|---|---|
| 1 | 1,129 | Four `read_file` calls |
| 2 | 166,103 | `record_finding` for batch 1 |
| 3 | 169,164 | Four more `read_file` calls |
| 4 | Not listed | Compaction fired |
| 5 | 5,635 | `search_files` |
| 6 | 5,751 | `search_files` |
| 7 | 5,829 | Final answer |

The first batch stayed under the trigger, and the second pushed the context past it. At turn 4, with all eight files read, a summary of about 2,783 tokens replaced every prior turn, and the context stood at 5,635 tokens on turn 5.

That summary held task state as well as facts. It opened with a task overview, marked batch 1 as done and batch 2 as in progress, and recorded that the batch 2 files had been read but their note was not yet recorded.

The smaller window came with a longer run. After the history was replaced, the agent made two additional `search_files` calls before answering, so it finished in 7 turns. The baseline run without context management finished in 5.